Two recurring agent jobs sit in the account of a conference-app company. One compiled daily speaker updates for an event that ended for good. The other sends sponsor digests and will be needed again in spring. An engineer tidying up is about to retire both the same way.

They need different operations. Each job is a scheduled deployment in Claude Managed Agents (beta header `managed-agents-2026-04-01`), which starts agent sessions on a cron schedule. Archiving one is terminal: the schedule stops and the deployment can no longer be modified. Pausing suppresses future scheduled triggers and can be undone by unpausing, so it is the choice for anything that must be reversible.

With the Python SDK:

```python
client.beta.deployments.archive(speaker_updates_id)  # permanent
client.beta.deployments.pause(sponsor_digest_id)     # reversible
```

In spring, `client.beta.deployments.unpause(sponsor_digest_id)` resumes the sponsor digest from its next scheduled occurrence. The archived speaker job cannot be changed again.